**Is a plugin's installation value its own or the marketplace default?**

An organization-owned plugin in Claude Enterprise has an organization-wide installation value, which may have come from its marketplace's default. The Plugins API reports the value in `organization_installation_preference` and says whether it is inherited in `organization_installation_preference_inherited`. Member-owned plugins have neither, so the two fields read `null` for them. To tell the cases apart, check for `{"type": "organization"}` versus `{"type": "user", "user_id": "user_..."}`, the latter meaning a member's personal marketplace. Those shapes appear in the plugin's `owner` field.